Seven hours of autonomous work and 99.9% numerical accuracy were the results Anthropic reported for a test of Claude Code on a very large codebase. The task was to implement an activation vector extraction method in vLLM, which Anthropic described as a 12.5-million-line codebase. The engineers who ran the test were from Rakuten, according to Anthropic's article on agentic coding trends dated January 21, 2026.